A crossword-construction tool has one saved agent that writes clues. Its developer is curious whether a different Claude model handles puns better on Sunday's puzzle, but editing the agent would change it for every other puzzle too.

Claude Managed Agents (beta) covers this with a per-session override. A session is one instance of an agent inside an environment. When creating it, pass `agent` as an object whose `type` is `"agent_with_overrides"`, and that session departs from the saved configuration without a new agent version being made. Trying another model and granting an extra tool for one session are the typical uses.

In the Python SDK, with `agent` and `environment` created earlier:

```python
sunday_session = client.beta.sessions.create(
    agent={
        "type": "agent_with_overrides",
        "id": agent.id,
        "model": {"id": "claude-sonnet-5-6"},
    },
    environment_id=environment.id,
)
```

The supplied `model` object replaces the agent's `model` in full, including any `effort` setting.